For a Python request that must come back with precisely one tool call, start from a model that supports forced tool use, such as Claude Opus 5 (`claude-opus-5`). The variable `tools` below stands for the list of tool definitions.

```python
client = Anthropic()

response = client.messages.create(
    model="claude-opus-5",
    max_tokens=1024,
    tools=tools,
    tool_choice={"type": "any", "disable_parallel_tool_use": True},
    messages=[
        {"role": "user", "content": "What is the weather in San Francisco and New York?"}
    ],
)
```

Swapping in a model that lacks forced tool use turns this request into a 400 error. The Claude Python SDK setting responsible for the single call is `tool_choice` type `any` plus `disable_parallel_tool_use`.